**Q: How does `docker-memory` differ from the plain `docker` self-hosted sandbox demo?**

Both are in Anthropic's claude-quickstarts repository under `managed-agents/self-hosted-sandboxes`, and `docker-memory/` is the `docker/` demo with two additions. First, the container runs `EnvironmentWorker` from the Python SDK, and that worker is what downloads the session's memory store and syncs changes to it. Second, the environment key, the credential that the host uses to poll the self-hosted environment for work, never enters a container. In the baseline `docker/` demo that key is used everywhere, including inside the containers.